While testing a science trivia bot, a QA engineer named Ola sends "What is quantum computing?" twice and gets replies that open differently. She starts filing a defect. For Claude on Google Cloud's Vertex AI, this variation follows from how the generation stage works. Claude represents the input as embeddings, lists of numbers that have been adjusted for context. These pass through an output layer that produces a probability for each possible next word. As an illustration, the first word might be 30% "Quantum", 23% "Great", 19% "Are", 10% "What", 10% "This", and 8% "To". Claude does not always pick the highest-probability word. It uses a mix of probability and randomness to create more natural, varied responses, so one reply may begin with "Quantum" and another with "Great".